A thesis supervisor has little time and wonders whether asking Claude to check a paper against its data will bury her in numbers. She wants to see quickly how bad things are and which findings deserve her attention.

Claude Academy's example of verifying statistics from raw data in Claude.ai shows what such a summary looks like. For a paper on chronic sleep deprivation in C57BL/6 mice, Claude reported 31 statistical claims checked and sorted them into three groups: 22 verified correctly, 3 minor discrepancies and 6 requiring attention. It then listed the critical issues and explained why each matters, noting for instance that a sample size discrepancy affects the statistical power and validity of all control group comparisons. To run such a check, she uploads the manuscript and its data files and asks Claude to verify each claim and highlight the issues.